**Our Claude Fable 5.1 coding agent has several annoying habits. Is each one a separate prompting fix, or do I need a different model?**

Each habit has its own prompting pattern on Claude Fable 5.1:

- One tool call per turn in agent loops: prompt it to batch independent calls.
- Entire files rewritten for a small change: ask it to prefer targeted edits.
- Fixes or extensions nobody requested, or more committed test files than needed: tell it to keep changes and tests to what the task asks for.
- A lead agent sitting idle while subagents run: let the lead keep working.
- Turns that end early, or requests for permission to do work you already asked for: prompt it to finish the whole task.

Start with the pattern that matches what you observe.